Rotating a repository's token from sandbox code draws a 400 even with the session's own organization's key, and so does adding a file to a session; a key owned by a different organization gets 400 or 403 on both. Requests that only read or delete session resources escape these errors when the session's organization owns the key. The rule is one of the Claude API restrictions on `limited` cloud sandboxes in the Claude Managed Agents beta, phased in starting December 14, 2026.